The discernment-nudge skill in Anthropic's anthropics/skills repository sets wording rules for the prompts in its nudge, the follow-up questions Claude appends to an answer. Claude is told to phrase each prompt as something the user could ask it verbatim: first person, conversational, and in question form. The skill also limits length, asking that each prompt stay under about 120 characters so that it reads at a glance.